**Q: Aqua plugin: what's the order of work, start to finish?**

According to its listing in the Claude plugin marketplace, Aqua (AI-powered Quality & Unified Application Engineering) runs through four broad phases:

1. Adaptation of existing code, or stack research.
2. Deployment setup and cold start.
3. Toolkit and agents.
4. A feature loop.

The last phase, the feature loop, is built on three things: GitHub Spec Kit, Ponytail and security skills. Together, the phases form a staged workflow that carries a new project from an idea, or an existing codebase, to shipped features. Deployment setup comes early in that sequence, ahead of the toolkit, the agents and the feature loop.